**Two paths for a new `sub` that need no extra login**

A new `sub`, meaning a Sign in with Claude (beta) user identifier that no account holds yet, can take two paths without an extra login:

- **No account has the email address:** present your privacy policy and your own terms, then create an account.
- **An account has the address and the ID token's `email_verified` claim is `true`:** use that account. The user doesn't have to log in to it.

Either path ends the same way. Store the `sub` on the account first, and start your own session for the user afterward.